**I've been playing with the Claude Managed Agents finance assistant built on CopilotKit, and it remembered my earlier question when I asked a follow-up. I'm assuming the `@ag-ui/claude-managed-agents` adapter ties each chat thread to its own session and also takes care of the streaming. Have I got that right?**

Yes. The `@ag-ui/claude-managed-agents` package keeps one AG-UI thread per Claude Managed Agents session. In the finance assistant quickstart from `anthropics/claude-quickstarts`, each chat thread therefore maps to one managed session, which is why the agent remembers the conversation. Token streaming also lives in the package, along with three other responsibilities: tool activity, interrupts, and time caps on each turn. The quickstart's server caps a turn at 5 minutes.